Two complaints reach Sofia, the only web developer at a small accounting-software firm, on the same morning. One agent cannot connect to a customer's page at all. Another asks what should happen to the shared view when the customer reloads the browser.

The firm uses the Zoom Cobrowse SDK, and the zoom-cobrowse-sdk skill, included in the partner-built Zoom plugin in anthropics/knowledge-work-plugins on GitHub, routes these as separate tasks. To debug session connection issues, it points to three places: the common-issues guide (`troubleshooting/common-issues.md`), the error-code guide (`troubleshooting/error-codes.md`) and the `session_error` session event covered in `examples/session-events.md`.

Page refreshes have a different path. There the skill points to its auto-reconnection example, `examples/auto-reconnection.md`, and to the session-recovery part of its session lifecycle guide, `concepts/session-lifecycle.md`. Sofia uses the first set for the failed connection and the second for the reload question.